Opus 5 became the default model for seat-based Enterprise subscriptions in Claude Code 2.1.251. The change applied to Enterprise subscriptions of the seat-based kind, and it brought their default in line with the one used on other premium plans at the time of that release. Claude Code is Anthropic's agentic coding tool for the terminal.